**Claude Desktop: only the claude.ai sign-in screen appears**

A claude.ai-only sign-in screen, with no organization option, on a device meant for Claude for Government means the managed configuration never reached Claude Desktop. Four causes are likely: the configuration profile was not delivered, a key name is misspelled, the value sits in the wrong location or registry type, or nobody relaunched the app after the change. Verify delivery in the device management console and check a diagnostic report (**Help**, **Troubleshooting**, **Generate Diagnostic Report**). After that, fully quit Claude Desktop and reopen it.